**Q: Does Anthropic keep any record of requests that go through our self-hosted Agent Proxy? I believed bodies were never included.**

It can keep records, and some include part of the body. For sessions in Claude Tag, and the sessions and Claude Tag routines they start, Anthropic can keep network events for requests through Claude Code's self-hosted Agent Proxy, on a best-effort basis.

For GitHub traffic that the proxy relays to Anthropic, which happens in sessions that use Anthropic-managed git, an event includes up to the first 4 KB of the request body and of the response body. You may be thinking of checks, the request descriptions the proxy sends before forwarding. Today, checks don't include request or response bodies.